**Q: I assumed the product-legal plugin in claude-for-legal ships with a standard table of launch risks and just asks me to tweak it. Is that how its risk calibration gets made?**

No, the table comes from your own history. The `cold-start-interview` skill in Anthropic's `product-legal` plugin tells Claude to take 10 past launch review documents as seed docs, pulled from the launch tracker or Drive, and to read all of them. From those reviews Claude is to build a risk calibration table based on what actually blocked a launch versus what shipped. The skill then has Claude show you the table for confirmation, so you get to check it.